Priya maintains a logistics backend and often keeps one Claude Code conversation open for an entire afternoon of refactoring. The terminal flickers as Claude works, she worries about memory in such long sessions, and she would like to use her mouse inside the interface.

Fullscreen rendering fits all three concerns. It is an alternative rendering path for the Claude Code CLI, offered beside the classic renderer, and it eliminates flicker, holds memory usage flat in long conversations, and adds mouse support. Priya can try it in the conversation she already has open:

```text
/tui fullscreen
```

Running `/tui default` takes her back to the classic renderer. Fullscreen rendering is a research preview, so its behavior may change based on feedback. Whether a person starts in fullscreen or classic depends on their setup.